The first test call to a laundromat chain's machine-status server failed, and the developer has read only that server's own output, which shows nothing useful.

The next place to look is the software in between. The chain connects through an MCP tunnel on Claude Platform (research preview), which the Anthropic Helm chart installs as a single Deployment named `mcp-tunnel`. It runs two containers, `mcp-proxy` and `cloudflared`, each with its own log. The proxy is configured with the routes to upstream MCP servers, and `cloudflared` connects out to the tunnel edge.

When verification from a Managed Agent session or a Messages API request fails, read both logs, choosing the container with `-c`:

```bash
kubectl -n mcp-tunnel logs deploy/mcp-tunnel -c mcp-proxy
kubectl -n mcp-tunnel logs deploy/mcp-tunnel -c cloudflared
```

These commands assume the chart was installed in the `mcp-tunnel` namespace.